**Q: Technical work dominates Claude's API usage, right?**

It accounted for nearly half. Anthropic's 2025 Economic Index found that 44% of Claude's API traffic mapped to computer and mathematical tasks. The 2026 State of AI Agents Report says that its own survey reflected the same pattern: nearly all organizations were adopting coding agents, followed by similarly quantitative tasks including supply chain optimization and financial planning. The report summarizes both results by saying that usage is concentrated in predictable places, namely where model capabilities are strong, deployment barriers are low and employee adoption is quick.